Zocks, as its Claude marketplace listing describes it, is a connection between Claude and the client data that financial advisors rely on. The listing says this data includes conversation intelligence and meeting insights. It also includes the goals, concerns and planning opportunities captured across every interaction with a client. Claude receives this material as context through Zocks.